A Primary Owner or Owner on a Claude Team or Enterprise plan may want members to bring seat and access questions to the IT help desk without handing over ownership or granting anyone new permissions. The Primary Owner keeps that position, and every member keeps the same role and permissions, when the organization does this by naming an internal help contact.